**Q: What's the URL for the Claude for Government Analytics API?**

Send a GET request to your Claude for Government host, which is the domain name in the address of your organization admin portal. The Analytics API, currently in beta, has two paths:

- `/gateway-api/v1/organizations/analytics/usage` returns token usage.
- `/gateway-api/v1/organizations/analytics/cost` returns estimated cost.

A usage request therefore goes to an address of this form:

```http
GET https://<claude-for-government-host>/gateway-api/v1/organizations/analytics/usage?starting_at=2026-10-31T00:00:00Z
```

You don't have to assemble the address by hand. In the organization admin portal, go to **Settings > Admin API keys** and find **Calling the Analytics API**, where you can copy your full address and a sample curl command.